**Saying nothing about zoom means opposite things in two tool versions**

Silence about zoom produces different results depending on the version of Claude's computer use tool. In a `computer_20251124` entry, not setting `enable_zoom` leaves zoom off. In a `computer_toolset_20260801` entry, leaving out `configs` leaves it on, so the application must be ready to carry out zoom calls. A developer migrating on the Claude API has two choices: implement the `zoom` action, or preserve the earlier behavior by disabling that member. The setting for the second choice goes inside the toolset entry:

```json
"configs": {"zoom": {"enabled": false}}
```